**I'm poking around the anthropics/k12-teacher-skills repo. When does the check-for-understanding skill make slides, and what does the teacher end up with?**

The k12-check-for-understanding skill, which builds a short formative check of 1–3 items for a math standard, has a rendering file at `rendering/claude-artifact.md` that covers this case. That file applies when Step 5 of the skill found a Slides type. On that path there are two outputs. The check itself becomes a slide deck that the teacher projects for the class, and the teacher guide becomes a Claude Doc. The slides path is conditional on that Step 5 result, so the instructions in `rendering/claude-artifact.md` are not meant for runs where no Slides type was found.